Three test uploads, three different rejections: a developer at a semiconductor distributor is trying destinations for a parts-lookup add-on for Claude and wants to know what each status means.

For `POST /v1/organizations/plugins` in the Plugins API (Claude Enterprise organizations only, Enterprise Admin API key with `write:plugins`), `marketplace_id` must name an organization-owned `manual` marketplace. Other destinations fail like this:

| Destination | Status |
| --- | --- |
| A marketplace synchronized from Git | `400` |
| A marketplace that already holds 1,000 plugins | `400` |
| A member's personal marketplace | `403` |
| An ID that is not a marketplace of the organization | `404` |

For these `400` cases, the remedy is to upload to another `manual` marketplace or to change the repository instead. For a `404`, the developer takes the correct ID from the list marketplaces endpoint, `GET /v1/organizations/plugin_marketplaces`.